**Cowork virtualization errors on a PC with VMware or VirtualBox**

On a Windows machine where VMware or VirtualBox sits alongside Claude Desktop, a Cowork virtualization error is a reason to confirm that the Windows hypervisor starts at boot. Open an elevated prompt, run `bcdedit`, and look for Auto beside the `hypervisorlaunchtype` entry. Any other value is corrected with the following command, followed by a restart of the machine:

```
bcdedit /set hypervisorlaunchtype auto
```